A cancellation of a Claude Pro, Max, or Ultra subscription does not end the plan on the day it is submitted. It takes effect when the current billing period ends. Until that date arrives, the subscriber can keep using the paid plan. For example, a Claude Max subscriber who cancels in the middle of a billing period still has Max for the remaining days of that period.